**I'm new to all this. If I try the "Ship Your First Managed Agent" workshop, what do I start with, and do I have to write all the code myself?**

You start with a Streamlit on-call dashboard that shows three pages open and an SRE (site reliability engineering) Agent panel that is offline. You do not write everything by hand: Claude Code fills in `agent.py` one part at a time, and you make the judgment calls along the way. This Code with Claude workshop sits in the `ship-your-first-managed-agent/` directory of the GitHub repository anthropics/cwc-workshops, and it was built so that a whole room can run it on one API key.